**Q: One of my hookify rules is getting in the way today. Deleting the file is the only way to turn it off, I assume?**

No, deletion is only the permanent option. The writing-hookify-rules skill of the hookify plugin (anthropics/claude-plugins-official) describes two ways to disable a rule. For a temporary pause, keep the file and change one line in its frontmatter, the YAML settings block at the top:

```yaml
enabled: false
```

To remove the rule permanently, delete its `.local.md` file.

If the rule only needs tuning, refine it instead: edit the `.local.md` file, adjust the pattern or the message, and test immediately. Changes take effect on the next tool use.